The tooling team behind a podcast hosting service tracks, in a hand-kept spreadsheet, which repositories Claude may edit from Slack and which it may only read. The sheet goes stale fast.

The Claude Tag API (beta, Claude Enterprise organizations only) has Bundle repositories endpoints that get and update this information. A Claude Tag Bundle gives Claude GitHub access wherever it is attached in Slack, through a write access list and a read-only list. With an Enterprise Admin API key in `ANTHROPIC_API_KEY`, reading needs `read:claude_tag` and changing needs `write:claude_tag`. In Python:

```python
client = anthropic.Anthropic()
repos = client.beta.organization.claude_tag.bundles.repositories

result = repos.retrieve("capp_011CZkZjLP1cWxj5EtMmdgbq")

result = repos.update(
    "capp_011CZkZjLP1cWxj5EtMmdgbq",
    repositories=["acme-labs/*", "acme/web"],
    read_only_repositories=["acme/api", "acme/docs"],
)
```

A read returns both lists at once. An update replaces each list that the request sends and keeps the other.